**Requiring approval before a custom tool runs**

Calls to a client-run custom tool in Claude Managed Agents are allowed without confirmation unless the definition says otherwise. To make each call wait for a `user.tool_confirmation`, choose `always_ask`. To let the server weigh calls one at a time and allow, ask or refuse, choose `auto`. These two and the default `always_allow` are the types of the tool's `permission_policy`. The client finds the server's per-call decision by reading `evaluated_permission` in the `agent.custom_tool_use` event. Agents are defined through `POST /v1/agents` with the beta header `managed-agents-2026-04-01`.

```json
"permission_policy": {"type": "always_ask"}
```